# PDF Tools: Questions About Limits and Fallbacks

PDF Tools is a Claude marketplace package that performs PDF operations locally and returns results to a host application through MCP.

**Can it be used through a remote connector?**
Not yet, according to its listing, which says no remote Claude/Cowork connector is included. The package targets Claude Desktop and other local MCP hosts.

**Does local operation mean that no document content is processed elsewhere?**
No. Files are read, rendered, edited and saved on the user's machine and are not uploaded to a separate PDF service. Text, images or metadata returned through MCP, however, may be processed under the selected host or model provider's data terms. Claude Desktop users decide which folders are readable or writable.

**What if Claude's WebFetch is blocked for a PDF link?**
PDF Tools can fetch from HTTP(S) URLs to the local machine in such cases too, then open the file at once in the viewer.

**What if Sign mode misses a place to sign?**
Sign mode detects signature, initials, printed-name and date zones. Where the automatic detector falls short, a region can be inspected, previewed and converted into a typed signing zone. Signatures, whether newly drawn or saved locally, can be placed on custom zones as well as detected ones, and so can dates and other text.

**What if a text read comes back empty?**
For a selected `read_pdf_content` extraction with no text, a rendered image of page 1 is returned when available. Broad text reads may not recognize later raster (image-only) pages or mixed text/raster documents.

**Is OCR included?**
Not currently. Renders are raster images and do not contain recognized text, and optional local OCR is planned but has not shipped.